**Q: When the board-minutes skill in claude-for-legal writes the line approving the prior meeting's minutes, does it stop drafting if it can't find that meeting's date?**

It doesn't stop. The board-minutes skill in Anthropic's corporate-legal plugin uses standard language for approving the minutes of the prior meeting, and it gives Claude two ways to handle the date. If the board calendar in `~/.claude/plugins/config/claude-for-legal/corporate-legal/CLAUDE.md` has the date available, Claude is told to pull it from there. Otherwise, the instruction is to leave a bracketed placeholder in the draft:

```
[DATE OF PRIOR MEETING]
```

Someone reviewing the draft would then replace the placeholder with the actual date.